**`close_tab` arrived with an empty string for `tab_id`. Return the unchanged tab list, or fail?**

Fail it with an error result: ordinary error text, `is_error: true`, and no `browser_state` block. In the Claude API's browser use tool (`browser_toolset_20260801`), the `tab_id` that Claude passes to `close_tab` or `switch_tab` falls under the same limits as the identifiers you report in `browser_state`, the block that lists open tabs. It must be non-empty, at most 4,096 characters, and free of control characters (including newlines) and Unicode line or paragraph separators.

The reason is that the API renders the call's `tab_id` into the result text, as in `Closed tab {tab_id}`. Have your executor validate the input first, and answer any violating call with an error instead of the block.